Scrolling through feature toggles for a new finance role, an administrator at a furniture maker can't find where to let the team see billing, limit Slack, or choose which models they get. He is editing a custom role on a Claude Enterprise plan, and he is on the Capabilities tab, which covers features such as chat and web search.

Custom roles govern three more areas, each with its own tab in the role editor at Organization settings > Roles. Admin permissions, which open areas like billing without making someone an Owner, are on the Permissions tab. Connectors that the organization has added, such as Slack or Google Drive, are on the Connectors tab. Model access is on the Models tab. These settings apply only to members whose role is set to "Custom."